**`ANTHROPIC_BEDROCK_BASE_URL`**

`ANTHROPIC_BEDROCK_BASE_URL` is an optional environment variable that overrides the Amazon Bedrock endpoint URL used by Claude Code. It exists for setups that rely on a custom endpoint or a gateway. Set it alongside `CLAUDE_CODE_USE_BEDROCK=1`, the variable that enables Amazon Bedrock. In Bash or Zsh:

```bash
export CLAUDE_CODE_USE_BEDROCK=1
export ANTHROPIC_BEDROCK_BASE_URL=https://bedrock-runtime.us-east-1.amazonaws.com
```